# Credential resolution in the knowledge-wiki notebook

The notebook of the knowledge-wiki quickstart, in the anthropics/claude-quickstarts repository, creates its client as `Anthropic()` and passes no credential arguments. The Anthropic Python SDK therefore walks its standard credential chain, an ordered list of places to look, and uses the first credential it finds:

1. `ANTHROPIC_API_KEY`
2. `ANTHROPIC_AUTH_TOKEN`
3. the profile that `ANTHROPIC_PROFILE` names
4. Workload Identity Federation
5. the active `ant auth login` profile

The quickstart's setup file, skill.md, shows two ways in, and they sit at opposite ends of this list. Exporting `ANTHROPIC_API_KEY` fills the first position. Running `ant auth login` interactively, with version 2.0 or later of the ant CLI (`ant --version` prints it), stores a profile that the SDK picks up unaided in the last position.

That ordering explains a warning in skill.md: do not set `ANTHROPIC_API_KEY` alongside a profile. A stale key left exported in the shell shadows the profile, and it does so silently. A key set next to `ANTHROPIC_AUTH_TOKEN` also prevails, but in that case the SDK logs a warning before using the key. To see which credential won, run:

```bash
ant auth status
```

Permissions are a separate matter. The quickstart runs on Claude Managed Agents (beta), and a call to `client.beta.memory_stores.create` or `client.beta.agents.create` may come back with a permission error. For that case skill.md sends the user to the organization's admin, to ask whether Managed Agents was turned off or the key was restricted.